**Is it the account or the company's settings?**

Ravi handles the IT help desk at a design agency. Staff using an in-house agent tool report that fast mode won't turn on, and he needs to know whether to look at an account or at organization policy.

The tool is built on the TypeScript Agent SDK, so its result messages (`SDKResultMessage`) can carry `fast_mode_disabled_reason` on Claude Code v2.1.219 or later. Four of its codes concern the account or organization:

- `free`: the account has no paid subscription or usage credits of the kind fast mode requires.
- `extra_usage_disabled`: usage credits are switched off for the account.
- `preference`: the organization has disabled fast mode.
- `model_not_allowed`: the fast mode model is missing from the organization's `availableModels` allowlist, or the provider refused fast mode for the session's model.

Ravi can ask the tool's developer to display this code, then route each ticket by its value.